Diego works on a property management app. His permission check already examines each caller's Zoom credential, and the handler that runs afterward needs the same details. He would rather not look them up twice.

The example `requireScopes` middleware in the Authorization Patterns reference of the Zoom plugin for Claude covers this. It is Express.js code for an application's own backend that confirms an OAuth token carries the scopes, or named permissions, a route requires. When none are missing, it attaches its findings to the request for downstream use and passes control on:

```javascript
req.zoomToken = tokenInfo;
req.zoomScopes = tokenScopes;
next();
```

Here `req.zoomToken` holds the token information, and `req.zoomScopes` holds the list of scopes made by splitting the token's scope string on spaces. Calling `next()` lets the route continue. Diego's handler reads those two properties directly from `req`.